A bioinformatics engineer has raw paired read files from many samples and a deadline. She needs separate counts of mature and intron-containing transcripts, and she wants a quicker route than velocyto. The veloVI reference in the scvi-tools skill of Anthropic's bio-research plugin (knowledge-work-plugins repository) gives kb-python, which is kallisto|bustools, as a faster alternative for producing the spliced and unspliced counts that RNA velocity analysis needs.

```bash
kb count \
    --workflow lamanno \
    -i index.idx \
    -g t2g.txt \
    -c1 spliced_t2c.txt \
    -c2 unspliced_t2c.txt \
    -x 10xv3 \
    -o output \
    R1.fastq.gz R2.fastq.gz
```

The command runs `kb count` with the `lamanno` workflow. It passes `index.idx` to `-i`, `t2g.txt` to `-g`, the spliced file to `-c1` and the unspliced file to `-c2`. It sets `-x 10xv3`, names `output` with `-o`, and ends with the two FASTQ files.